Questions about which amounts are due, which remain outstanding and what is trending can be put to Claude once BILL is connected, since summarizing these things is one of the abilities the BILL listing in the Claude marketplace names. The same listing says that the connection lets Claude look through card transactions, invoices, payments and bills by searching them.